**Decision guide: which listed product makes an app, a site or a video?**

Anthropic's "Powered by Claude" directory, a curated list of businesses that use Claude, includes several products for making things. This guide sorts six of them by the intended output, following each company's listing.

**For a mobile app,** the matching entry is Rork, under Coding tools. Users describe a real mobile app in plain English, and Rork's listing says they can publish it to the App Store in three clicks.

**For a full-stack app built without local setup,** look at Replit, also under Coding tools. Technical and non-technical users alike can build and deploy directly from the browser, with no installation, setup or configuration.

**For a team building and deploying applications,** Lovable (Coding tools) is an AI-powered development platform offering code generation and automated workflows.

**For an online presence,** Hostinger is a web hosting provider filed under Creative content. Its services include the AI-powered Hostinger Horizons.

**For video,** there are two Creative content entries to weigh:

- InVideo is an AI-powered video creation platform with AI-driven editing, templates and automated workflows.
- Mirage has two products. Captions generates and edits short-form videos, while Mirage Studio is meant for scaling video production. The listing describes both as powered by Mirage's own foundation models.

Within Mirage's offering, the deciding question is whether the job is producing and editing short-form clips, which points to Captions, or increasing the scale of production, which points to Mirage Studio.